**Are the Organization API endpoints in `ant` generally available yet?**

*I last looked in late August 2026, when they had just appeared. I've been waiting for GA before automating our org administration.*

They reached GA. The Anthropic CLI (`ant`) added support for Organization API endpoints in version 1.27.0 (2026-08-26), and version 1.37.0 (2026-09-30) recorded them as generally available.

Version 1.37.0 also expanded the Admin API with:

- Claude Enterprise analytics, spend limits, and RBAC (role-based access control) groups and roles
- per-user usage and cost reports in the analytics
- Plugins and Plugin Marketplaces

The same release allowed removing a plugin's org-wide installation setting. GA methods for analytics, spend limits and RBAC followed separately, in version 2.5.0 (2026-11-02).